**An MCP server we approved later changed its tool schemas. Is that just a new version, or a security issue? Who decides how to think about this?**

That question falls to the Model Context Protocol (MCP) Security Interest Group, under the name runtime drift and post-admission change. The topic covers how to treat changes to tools, schemas or behavior that happen after an MCP server has been approved. The classification you're asking about is part of it: whether such changes count as versioning, as grounds for re-approval, or as security events. The group's discussion agenda lists "Runtime drift: `list_changed` semantics after approval" with the status Open, so that item is still under discussion. You can bring your case to the `#security-ig` channel on the MCP Contributors Discord.